"They want the same part for less," a sales manager tells the estimator after a buyer pushes back on a quote. He asks whether someone now has to reopen the CAD work before a revised number can go out.

Under the rfq-to-quote skill in the Claude for Manufacturing plugin, a counter on price does not re-run step 7, the design step where the internal estimating model is built, and it never reopens CAD. The reason is simple: nothing about the part changed. The `quote-build` skill, which produces the customer quote and the internal cost sheet, re-derives the figures from the stored operation record. The revised quote then goes through Gate 4, where the estimator reviews and releases it, like any other quote.